**How should `roles` look when my identity provider is shared with other companies?**

*I've set `groups_claim` to `repository_owner_id` for GitHub Actions on self-hosted Claude Managed Agents. Can I keep my older wildcard entries and a fallback role?*

Remove both. When a provider uses one `issuer_url` for all its customers, the `roles` list is all that blocks outsiders, so three rules apply to that issuer entry:

- Write each allowed claim value as a `group`, in quotes, with neither `*` nor `?` in it.
- Delete all other `roles` entries, including patterns like `"eng-*"`.
- Leave `default_role` unset.

With a placeholder standing in for your real value, the relevant part looks like this:

```yaml
groups_claim: repository_owner_id
roles:
  - group: "<your repository owner ID>"
    role: user
```